After a month-long pilot, Priya's mobile team is tired of typing a comment on every pull request to summon help. She wants it to arrive unprompted.

For PR Steward, which addresses review feedback and attempts to fix failing checks and merge conflicts, the setting she needs is **On**, found in the **Steward** menu after clicking **Edit** beside the repository on the **Claude Ship** page. PR Steward then starts when an eligible pull request is opened, reopened, or marked ready for review. An open one that it hasn't started on before is picked up at the next push.

Bots are treated differently. On a pull request from a bot that the repository lists in `.claude/skills/steward/SKILL.md`, PR Steward starts only after a check fails or when someone asks. If Priya also wants draft pull requests covered, **On (including drafts)** works the same way and adds them.